Rafael builds a research assistant that connects over HTTP to many third-party Model Context Protocol (MCP) servers. His client speaks both the older handshake-based protocol version and the newer stateless one, and he keeps a hand-edited list of which servers are still old. The list is always out of date.

MCP proposal SEP-2575, "Make MCP Stateless" (created 2025-06-18, status Final), lets an HTTP client find out by trying. The client may attempt any new-version request, for example `tools/list` with the `MCP-Protocol-Version` header. A server that supports only the old version returns `400 Bad Request` (or `Unsupported protocol version`). The client then falls back to the old version and performs initialization for future requests.

This approach is for HTTP only, because a STDIO client cannot rely on a per-request error to detect the version. The SEP is a historical record, so Rafael verifies against the current MCP specification.